Five bids for a new facilities contract sit on an office manager's desktop, and she needs them compared before a meeting. She does not want to spell out each step, such as opening a file, pulling prices and building a table.

With Claude Cowork, a version of Claude that works with the user's files and connected work apps, she describes the outcome she wants. Anthropic's Claude Cowork product guide gives a matching example request, "compare these five vendor proposals," alongside "build me a quarterly planning deck." Once the outcome is stated, Claude plans the steps, executes them, and delivers something tangible across the user's files and tools. The office manager's part is to name the result; working out and carrying out the steps falls to Claude.